A head of legal at a retailer has one contract term her team will never sign, and she wants it spotted before anyone spends time on smaller clauses. Step 2 of the vendor-agreement-review skill in Anthropic's commercial-legal plugin tells Claude to check the playbook's "one thing", the team's deal-breaker, first. If the term is present, the memo carries this block:

```markdown
## ⛔ DEAL-BREAKER PRESENT

**Section [X.X]** contains [the deal-breaker]. Per the team playbook, this is a
hard no. Recommend:

- [ ] Push back — propose [specific alternative language]
- [ ] Walk — if counterparty won't move, we don't sign

Detailed review below is provided for completeness but is moot unless this is
resolved.
```

She can push back with specific alternative language or walk away if the vendor won't move. The deal-breaker itself is read from `~/.claude/plugins/config/claude-for-legal/commercial-legal/CLAUDE.md`.